Fair value estimates and economic moat ratings are available inside Claude for Financial Services, along with investment research and proprietary analytical metrics. A portfolio manager who wants any of these while working in Claude can pull them in without switching platforms. They come from Morningstar, one of the financial data providers that Claude accesses through integrations known as Connectors.